**Q: I fixed the settings on a Claude API telemetry destination and re-enabled it. I assumed that would clear its delivery health and give me a clean slate. Doesn't it?**

It doesn't. Delivery health, the most recent delivery results that the Claude API records for a telemetry destination, is not reset by changes to the destination's configuration or state. Results recorded before your update remain after it.

The separation runs in the other direction as well: changes to the delivery health fields do not change the destination's `updated_at`. Both rules apply to `TelemetryDestinationDeliveryHealth` and to `TelemetryDestinationSignalDeliveryHealth`, which covers one signal of the destination.